**I'm new to this. Our company has a lot of internal jargon and an unusual team setup, and I'd love for Claude to know all that when I use the finance plugin from Anthropic's knowledge-work-plugins repo. Where does that information go?**

It goes in the plugin's skill files. Skills, kept in each plugin's `skills/` folder, hold the domain expertise, best practices and step-by-step workflows that Claude draws on automatically when they are relevant. The README for anthropics/knowledge-work-plugins says to drop your terminology, org structure and processes into those files so that Claude understands your organization. The same method applies to the finance plugin and to the other plugins in the repository.